A software engineer describes his company's product in a single phrase, a machine-learning gadget that watches the heart, and asks for a study plan. The phrase could fit several quite different clinical uses.

Anthropic's clinical-trial-protocol skill, in the anthropics/healthcare repository, anticipates this case. Its Clinical Trial Initialization Skill gives example clarifying questions for a vague device such as an "AI heart monitor":

1. "Is this intended for continuous monitoring in a hospital setting, or for home/ambulatory use?"
2. "What specific cardiac conditions is it designed to detect (e.g., arrhythmias, heart failure, ischemia)?"
3. "Is this for initial diagnosis or for ongoing monitoring of known conditions?"

The three questions cover setting, conditions detected and clinical purpose. Answers are recorded under `discovery_clarifications` in the metadata file, which has a `setting` field. Stating those three points in his first message would remove much of the ambiguity that triggers such questions.